Kenji has two Claude Code sessions open on his Linux laptop. One is reworking a database schema, and the other needs to update the API layer once that work settles. He has been telling the second session to ask the first, over and over, whether it is done yet.

Cross-session messaging has a better fit. `SendMessage` is the tool that lets Claude Code sessions message each other, and version 2.1.236 (August 19, 2026) added `notify_when_idle` to it on macOS and Linux. It asks another session on the same machine to send one notice when it next goes idle, so no polling is needed.

Kenji has the API session message the schema session with `notify_when_idle`. The option is opt-in, so it must be requested, and it is one-shot: a single notice arrives for the next idle moment.